**`agents/setup.sh` in the Daily brief quickstart**

`agents/setup.sh` fills two gaps in the setup of the Daily brief quickstart for Claude Managed Agents. `ant apply` manages the vault container, which holds credentials, but never its contents, so the script adds the two credentials itself with this command:

```
ant beta:vaults:credentials create
```

It also writes the vault's ID into `vault_ids` in `deployment.md`, since a deployment takes vault IDs, not a file reference.